`AUDIO_SAMPLE_RATE` is the Zoom RTMS enum for audio sample rates. Its numbering starts at 0, and that 0 is a real rate, 8000 Hz, not an `UNDEFINED` placeholder as in several other RTMS enums. The RTMS data types reference in the Zoom plugin for Claude (anthropics/knowledge-work-plugins) lists four rates:

```
0  SR_8K   8000 Hz
1  SR_16K  16000 Hz
2  SR_32K  32000 Hz
3  SR_48K  48000 Hz
```